**Four groups of Claude Agent SDK features that become client work**

Plan mode, output styles and slash commands, `PreToolUse` / `PostToolUse` hooks, and `max_turns` (`maxTurns` in TypeScript) are features that the Claude Agent SDK handles automatically. The SDK runs in a process you operate. After a migration to Claude Managed Agents (beta), Anthropic runs the agent loop on its own infrastructure, and the tradeoff is that these four groups become the responsibility of your client, the code that sends and receives session events.